Claude Models on Google Cloud (Anthropic managed), the Claude API run by Anthropic and reached through a Google Cloud project, is bought and billed through Google Cloud Marketplace. For a customer who has a Google Cloud spend commitment, usage of the offering counts toward that commitment. It's treated in the same manner as the customer's other Marketplace purchases.